The IT lead at a publishing house runs Claude Desktop as a third-party (3P) deployment. Editors have started building near-duplicate homemade skills, and she has been asking them by email to stop. She would prefer a setting that removes the option.

That setting is `skillCreationEnabled`, which Claude Desktop v1.25927.0 (2026-08-04) added for third-party deployments. It controls whether users can create and upload their own skills, and it defaults to on, so she has to turn it off deliberately. Setting it to `false` has two effects: it hides the creation and upload surfaces from users, and it turns off Claude's skill-creation tools. She can find the key in the Setup window under workspace restrictions.